An answer about Claude Code given in public helps every colleague who reads it, not only the person who asked. For about five minutes of setup, a team can have a place where that happens: pin the Claude Code Quickstart link, pin a single strong example, and reply to questions in the open. The Claude Code champion kit recommends doing this in a dedicated `#claude-code` channel, and a recurring thread inside an existing channel is an accepted alternative.